**Does using a task budget hurt prompt caching? What's the cache-friendly way to set it up?**

Set the budget once, on the initial request, and let Claude self-regulate against the server-side countdown. Task budgets are a Messages API beta (header `task-budgets-2026-03-13`, supported models such as Claude Opus 5.6). The countdown marker that shows remaining tokens is injected server-side on each request, so it does not match across requests.

The mistake to avoid is lowering `task_budget.remaining` from your client on each follow-up request, since the changed value invalidates any cache prefix that contains it. If you resend the full history, omit `remaining`. If your own code compacts or rewrites the history, pass `remaining` on every request, but update it only when you replace the history.